The fields `priority`, `difficulty`, and `skip` in a commerce-evals case (the eval skill of the commerce-builder plugin in anthropics/commerce-agents) serve reporting and upkeep. With `priority` and `difficulty` set, a report can say which failures matter. The `skip` field is for a case that cannot run yet: the case stays in the suite carrying its reason and is not deleted.

```json
"priority": "critical | high | medium | low",
"difficulty": "easy | medium | hard",
"skip": "<reason, when a case cannot run yet>"
```